`CLAUDE_CODE_OPUS_4_6_FAST_MODE_OVERRIDE` is a retired Claude Code environment variable. It was removed in v2.1.160 and is now a no-op, so setting it in a shell or a settings file changes nothing. Before its removal, it pinned fast mode to Claude Opus 4.6 rather than the current default model for that mode. Claude Opus 4.6 no longer supports fast mode.